**Q: When an admin changes org settings, how does that show up in the Compliance API? One event per setting?**

Setting changes appear in Anthropic's Compliance API activity feed, `GET /v1/compliance/activities`, as `ClaudeOrganizationSettingsUpdated` activities. Each one has an `updates` array with an entry per organization setting that changed. An entry's `type` names the setting, and `previous_value` and `current_value` hold its state immediately before and after the change. Both values are optional and may be null, so a parser should accept a missing or null field. What null means depends on the setting, and the values are not always booleans: `claude_data_certified_queries_plugin_id` carries strings. Here is an entry for "Ask your org" being switched on:

```json
{
  "type": "ask_your_org_enabled",
  "previous_value": false,
  "current_value": true
}
```